**When an MCP server cannot finish without client input**

Sometimes a Model Context Protocol (MCP) server has to obtain sampling, elicitation, or roots input from the client before it can complete a request. Under the 2026-07-28 specification, servers must not initiate JSON-RPC requests, so the need is expressed in a reply: an `InputRequiredResult`. The client sends the request again, this time including `inputResponses` that match what was asked. The name for this exchange is Multi Round-Trip Requests.